`_summary.md` is the run summary that the `/oc-status` skill writes once it has processed all matters. The skill, part of the litigation-legal plugin in Anthropic's claude-for-legal repository, drafts status emails to outside counsel and saves the summary in a folder named for the run date:

```
~/.claude/plugins/config/claude-for-legal/litigation-legal/oc-status/[YYYY-MM-DD]/_summary.md
```

The file reports how many matters were processed, how many drafts were created, and whether Gmail drafts were created or skipped, with the reason for skipping.